The `github_app` field on the Claude Compliance API activities `github_app_installation_linked` and `github_app_installation_unlinked` says which GitHub App an installation belongs to. It is optional, and its schema allows `"claude_approvals"`, `"unspecified"` or null. The field is set only for the Claude Approvals GitHub App, with the value `claude_approvals`. If `github_app` is absent from the activity, the installation belongs to the Claude GitHub App. Both activities come from `GET /v1/compliance/activities`.